**Fresh screen after each batch: fix it in the prompt or in code?**

Either is available with Claude's `computer_toolset_20260801` toolset, where a batch action is several actions returned in one turn. The prompt route is to tell Claude, in the system prompt, to end every batch with a screenshot. The code route skips waiting for Claude to ask: your application takes its own screenshot and adds it as an extra `image` block on the last result in the batch.

```json
{
  "type": "tool_result",
  "tool_use_id": "toolu_01Ppr3sZ3TnE9m6VUu4RyH2K",
  "toolset_name": "computer",
  "content": [
    { "type": "text", "text": "OK" },
    {
      "type": "image",
      "source": {
        "type": "base64",
        "media_type": "image/png",
        "data": "iVBORw0KGgo..."
      }
    }
  ]
}
```

Keep `"toolset_name": "computer"` on that result, because a member tool result that omits it is rejected.